**Q: I added `"deny": ["WebFetch"]` to Claude Code expecting it to cut off sandboxed `curl` as well. Does it?**

It does not. In the `deny` list, the bare `WebFetch` rule (the tool name with no `domain:` part) makes Claude Code remove the `WebFetch` tool, but the set of hosts that sandboxed commands can reach stays as it was.

The `domain:` form is what affects the sandbox:

```json
{
  "permissions": {
    "deny": ["WebFetch(domain:*)"]
  }
}
```

Under this rule Claude Code keeps the tool, refuses every fetch made with it, and leaves sandboxed commands unable to reach any host. Wildcards in WebFetch rules match fetches only in Claude Code v2.1.172 or later.